**Adding real credentials to the claude-cookbooks Kubernetes agent gateway**

A team that needs to issue, rotate or revoke tokens, or to apply role-based access control (RBAC) per tenant, will find none of that in the claude-cookbooks Kubernetes hosting tier for the Claude Agent SDK. Anthropic's example has no real identity provider (IdP), only a static token map called `GATEWAY_TENANTS`. The checks that tie each session to the tenant that created it can stay as they are when an IdP is introduced. The piece to replace, according to the example's README, is the gateway function `authenticate()`.